**Q: We don't want to build anything on an API. We'd just like staff across the company to use Claude and have it billed through AWS. Is there an option for that?**

Claude Enterprise in AWS Marketplace fits that case. Of the three options on Anthropic's "Claude on AWS" page, it is the one labeled Claude Apps, while Claude Platform on AWS and Claude on Amazon Bedrock are labeled Claude API. Anthropic describes Claude Enterprise in AWS Marketplace as secure products for employees, everywhere teams work, with billing through AWS Marketplace. In Anthropic's words, it is "A feature-rich way to put Claude in every employee's hands, billed through AWS."